When a User should no longer belong to an RBAC Group in a Claude Enterprise organization, the Claude API handles the change with a DELETE request against that specific membership:

```
DELETE /v1/organizations/rbac_groups/{rbac_group_id}/members/{user_id}
```

This operation is called Remove RBAC Group Member. Groups whose source type is `"scim"`, meaning an identity provider provisioned them, fall outside its reach, because the API cannot modify their membership. Organizations that are not on Claude Enterprise have no access to the RBAC Groups API that contains this call.